**Dictation vanished from Claude for Word after we switched to our LLM gateway. Bug?**

Not a bug. Dictation is one of three features that the Claude Office add-ins offer with a Claude account sign-in but not through a third-party platform (Amazon Bedrock, Google Cloud Vertex AI, Microsoft Foundry, or an LLM gateway). The other two are working across apps and icon search in PowerPoint. For icons, Claude builds them from shapes instead of searching.

The same gaps apply to members of an organization that manages the add-in from the Enterprise Admin Console. If your team needs one of these features, ask your Claude admin which sign-in path fits your organization.